**Applied as an EFS platform through the Verification Portal yesterday. How can I tell whether Anthropic has signed off?**

Ask Amazon Bedrock from the AWS CLI. Anthropic reviews every application to become an Enterprise Frontier Safeguards (EFS) platform, and the program's status shows the result:

```bash
aws bedrock get-trusted-access-program \
  --program-identifier anthropic-efs-platform \
  --region us-east-1
```

You're approved once the returned status reads `eligible`. Approval isn't the final step, though. You still turn off EFS and Enterprise Data Controls for the AWS account, which could end its zero data retention, and then enroll the account in `anthropic-efs-platform`.